A game studio's quest-writing assistant keeps long sessions open, and it asks a second model for guidance. A deploy swapped that second model's name for all sessions at once, and the ones already in progress on Claude Fable 5.2 started returning 400 errors.

The second model is configured through the advisor tool (beta), and its `model` field lives inside the tool definition. Changing it to `claude-fable-5-2` or `claude-mythos-5-2` is therefore an edit to `tools`. Claude Fable 5.2 runs a prefix check on each request to catch mid-conversation edits, and a request that sends earlier thinking blocks back after this change fails it.

The studio should apply the new advisor in new conversations. For sessions caught by the change, setting `thinking.block_binding.prefix_mismatch_behavior` to `"drop_block"`, with the `thinking-binding-controls-2026-08-01` beta header, avoids the 400 error by dropping the affected reasoning. That setting is a stopgap.